In a warehouse support chat, a worker asks Claude to read a carrier's delays page and look up a pallet. While the lookup is running, the worker types, "Check dock 4 too." The developer plans to bundle that sentence with the lookup output to save a round trip.

That bundle is invalid on the Claude API. The turn mixes web fetch, a server tool that the API runs, with a client tool that the warehouse code runs. The user message that continues such a turn may hold `tool_result` blocks only:

```json
{
  "role": "user",
  "content": [
    {
      "type": "tool_result",
      "tool_use_id": "toolu_01PjgRJLbXrXEMZwDNYLnBqk",
      "content": "Pallet is in aisle 12"
    }
  ]
}
```

The worker's new sentence should be queued. Once the turn completes, it goes to Claude as a separate user message.